# SEP-1024: Consent for One-Click Local MCP Server Installation

Some Model Context Protocol (MCP) clients offer a streamlined, "one-click" way to set up a local MCP server, meaning a server installed or configured by running a command on the user's own system. SEP-1024, titled "MCP Client Security Requirements for Local Server Installation," is the proposal that addressed the security of that flow. Den Delimarsky authored it, it was created on 2025-07-22, its type is Standards Track, and it reached Final status.

**The gap it described.** When the proposal was written, the MCP specification had no explicit security requirements for client-side installation flows. An attacker could craft an MCP server configuration, spread it through a link or through social engineering, and have arbitrary commands run on the system of anyone who installed it.

**The practice it established.** SEP-1024 set out a best practice for MCP clients with two parts. The user must give explicit consent before any local server installation command is executed, and the client must be completely transparent about which command it is going to run.

**Precedent.** The proposal named two clients that had already dealt with the risk. Visual Studio Code had implemented consent dialogs, and Cursor supported a consent dialog for one-click local MCP server installation.

**How to read it today.** SEP-1024 is kept as a historical record of the design as it was accepted. Changes made to the protocol after finalization do not appear in it, so the current MCP specification and its changelog are the authority for what a client is required to do.